**Q: I've got Contact Manager for GoHighLevel set up in Claude, and it's been fine for contacts, but what happens when I want something that isn't about contacts at all?**

That case goes to the `more-gohighlevel-tools` skill, one of the seven skills in MakeBox AI's Contact Manager for GoHighLevel plugin. It reads or changes any part of GoHighLevel other than contacts, and it shows everything MakeBox can do there. The skill's description says to use it when no other installed skill fits. In practice, a contact task such as finding duplicates has its own skill, `find-duplicates`, while a non-contact request that no installed skill matches is what `more-gohighlevel-tools` is for.